A dealership's assistant answers car owners' questions from a long owner's manual sent to the Claude API. Variant B came out both cheaper and faster than variant A, although the prompts barely differ. B ran straight after A, and A's run hit a burst of transient errors.

Two effects of the test rig can explain this. One is the prompt cache. If one variant runs warm, reading the manual from cache, while the other runs cold, cost and latency differences are partly an artifact of run order. The sign is a materially different cache-read share in the recorded tokens, and such a comparison should be flagged. The other is retries. When retry time counts as latency, whichever variant hit more transient errors looks slower. Timing only the final successful request removes that distortion.